**One replacement value for three old Haiku strings**

Whether a Claude API request pinned a dated snapshot or relied on an alias makes no difference to the replacement when the target is Claude Haiku 5.5. Three old values of `model`, one for Claude Haiku 3 and two for Claude Haiku 3.5, converge on a single ID:

```text
claude-3-haiku-20240307    ->  claude-haiku-5-5
claude-3-5-haiku-20241022  ->  claude-haiku-5-5
claude-3-5-haiku-latest    ->  claude-haiku-5-5
```

The third line is the alias of the second. Amazon Bedrock code is different: it uses the Claude Haiku 5.5 ID listed for that platform.